**A conversation about capturing transcripts: Inference hooks or the Compliance API**

Two engineers at a Claude Enterprise organization were planning how to collect conversation transcripts.

"My draft polls the Compliance API on a schedule," said Ines. "Is there another route?"

"Inference hooks," Tomasz answered. "They're only for Claude Enterprise, which we are. You run an HTTPS service, called an AI security server, and Anthropic posts a signed frame to it for each governed request. The frame carries the transcript. With the Compliance API you do the asking. With hooks, Anthropic pushes each frame to you in real time."

"That feature is for blocking requests, though. We have no rules to apply."

"You can skip the rules. Reply `{"action": "allow"}` to everything, with no conditions, and keep the frame. The server becomes an archive feed."

Ines sketched a handler: read the body, write it to object storage, then respond.

"Swap the last two steps," Tomasz said. "A governed request under enforcement waits for the verdict, so in your version each user also waits for the storage write. Send the allow first and persist afterward. That keeps our round trip out of the user's critical path."

"What happens if storage is very slow and I leave the order as it is?"

"The verdict timeout is 5,000ms by default and covers the whole exchange. Missing it counts as a webhook failure, and sustained failures trip a circuit breaker. After a trip, Anthropic stops contacting the server for verdicts, and our archive would stop receiving transcripts too."

Ines moved the write below the response.